Each branch of a bakery chain runs a daily-specials writer identified as `store:lyon`, `store:lille` and so on. The developer entered `store:` as the allowed identity, expecting all branches to get Claude API access, and none did.

The setting is `subject_prefix`, a matcher in a Workload Identity Federation rule, which decides whether an identity provider's JWT is exchanged for an Anthropic access token. Despite the name, it compares the JWT's `sub` claim exactly unless the value ends in `*`. The value `store:` therefore admits only a `sub` of precisely `store:`. A trailing asterisk turns on prefix matching:

```json
{
  "match": {
    "subject_prefix": "store:*"
  }
}
```

Now `sub` must start with the characters before the `*`. Both forms are case-sensitive, so a branch identified as `Store:nantes` is still refused.